**Will moving to unified Claude change what we pay?**

*Finance keeps asking me whether unified Claude comes with a different pricing model, and honestly I'm not sure what to tell them. Is our Claude Enterprise bill going to move?*

Pricing stays usage-based, so your spend depends on how members use Claude. The amount may still change. Unified Claude puts chat and Claude Cowork in one conversation, which changes what Claude can do for a member there. Depending on the task, agentic work (Claude running code or working with files and returning finished work) can use more tokens than a quick chat.

Your current spend controls were set when chat and Cowork were separate. Claude Enterprise admins have controls for managing this usage, so revisit them with the combined mix in mind.